**`enduser.sub` is missing for one user in our Claude apps gateway telemetry. Cause?**

Look at that user's subject, the `sub` claim your identity provider issues. The gateway omits `enduser.sub` from Claude Desktop and Cowork telemetry when the subject:

* exceeds 255 characters once percent-encoded
* contains a space
* contains a character outside printable ASCII
* contains any of `,` `;` `=` `\` `"` `%`

Only that one attribute is dropped, and the user's Desktop and Cowork telemetry retains its other attributes. Should `enduser.sub` be absent for everyone, confirm that the gateway server runs Claude Code v2.1.274 or later, the minimum for this attribute.